Marta, a product analyst, uses Claude Code with an MCP server that sometimes stops to ask her to fill in a form or open a web page. She keeps missing those requests while working in a spreadsheet.

These server requests are called elicitations, and Claude Code's `Notification` hook has four matchers for them:

- `elicitation_dialog`: an MCP server opens an elicitation form and she hasn't typed for about six seconds.
- `elicitation_url_dialog`: an MCP server asks her to open a browser URL and she hasn't typed for about six seconds.
- `elicitation_complete`: an MCP server reports that a URL-mode elicitation is complete.
- `elicitation_response`: an elicitation response is sent back to the server.

The first two match her problem. For forms on macOS, she adds this to `~/.claude/settings.json`, plus a second entry for `elicitation_url_dialog`:

```json
{
  "hooks": {
    "Notification": [
      {
        "matcher": "elicitation_dialog",
        "hooks": [{ "type": "command", "command": "osascript -e 'display notification \"MCP form waiting\" with title \"Claude Code\"'" }]
      }
    ]
  }
}
```